# Kickoff checklist for a first app on Claude Sonnet 5.6

**1. Confirm that the task fits.** Claude Sonnet 5.6 targets coding, agent, and enterprise workloads that are well scoped. Compare your idea with its typical uses:

- fixing bugs and generating targeted pieces of code
- analyzing data
- creating content
- understanding visual input
- using tools as an agent

An app that reads a photo of a chart and drafts a short commentary, for instance, combines visual understanding, data analysis, and content creation.

**2. Let Claude produce a starting point.** The `/claude-api` command lets Claude help you build with the model. With no existing code, ask for a new project:

```text
/claude-api build a small app that uses claude-sonnet-5-6
```

**3. Bring over prompts that you already have.** The same command can revise a project's prompts for the model. The second sentence of this request restricts the fixes to behavior that you have confirmed:

```text
/claude-api update this project’s prompts for claude-sonnet-5-6. Only fix behavior that I confirm.
```

If a whole codebase is moving from an earlier model, `/claude-api migrate this project to claude-sonnet-5-6` is the matching request.

**4. Note where the model's knowledge ends.** Claude Sonnet 5.6 has a training data cutoff of October 2026 and a reliable knowledge cutoff of October 2026. The second term refers to the date through which a model's knowledge is most extensive and reliable. List the features of your app that depend on events after that month, because they fall outside that range.